A new hire at a library system asks Claude how to reach a colleague named Okafor, then which Teams groups she belongs to and what channels they contain. Claude can answer none of it with the agency's current setup.

Three read permissions of the Microsoft 365 connector for Claude Desktop cover these questions, and none is selected by default. `People.Read` searches for people by name or email address; seeing their contact details requires Claude Desktop 19.9903.0 or later. `Team.ReadBasic.All` lists the member's teams in Microsoft Teams. `Channel.ReadBasic.All` lists the channels in the member's teams. An administrator selects the wanted ones under **Access** on the **Microsoft 365** card of the Claude for Government Config page, and each must also be added and approved on the Microsoft Entra app registration.